**How Athena Intelligence Adopts a New Claude Model and Configures Workflows**

Athena Intelligence runs its autonomous enterprise agent on Claude's API, and it wrote no model-specific integration code to do so. As described in Anthropic's case study, moving to a new model version is therefore a config update:

1. Validate the new version against the test suite.
2. Update the model pointer, the setting that names which model to use.
3. Deploy.

When Claude Sonnet 4.6 launched, this procedure had it live on Athena within 30 minutes. No retraining, re-prompting or downtime was involved. Brendon Geils, Athena's founder and CEO, attributed that speed to Claude's out-of-the-box instruction-following, which he said is strong enough that the company has never needed brittle fine-tuned layers on top of it.

Workflows are handled in the same spirit. They are configured with system prompts written in natural language instead of custom model training, so business users can set them up and adjust them without developers. After the initial deployment, the case study says, a new department is onboarded in hours.

This approach leans on how well instructions are followed. Speaking of Claude without naming a version, Geils said it "reliably executes complex, detailed, multi-page instructions where other models drift or generate false information," and he described that as what separates an AI that demos well from one that operates in production. His team also reported steady quality over dozens of decision points and hundreds of pages of context, where competitors degraded as complexity increased.

Athena also matches models to tasks. At the time of the case study, most autonomous workflows ran on Claude Sonnet 4.5. Claude Opus 4.6 was used for harder work such as multi-entity financial modeling, deep legal research across large document sets, and high-precision compliance workflows.